**Q: I assumed `fallbacks` was part of the Claude request format everywhere. We deploy on Vertex AI and may add Microsoft Foundry. Does it carry over?**

That assumption doesn't hold. The server-side `fallbacks` parameter, a beta feature in which the Claude API itself re-runs a refused request on another model, is unavailable on Vertex AI, Microsoft Foundry and Amazon Bedrock. Anthropic's docs don't list it for Claude Platform on AWS either.

On all four platforms, the fallback moves to your side of the connection. Register `BetaRefusalFallbackMiddleware` on your Python SDK client, and refusal fallback is handled client-side instead of by the server. For your deployment, both the Vertex AI client and any future Microsoft Foundry client should get the middleware, and their requests should not carry `fallbacks`.